# How to authorize mcpdo from an agent on a headless host

These steps apply to `mcpdo`, the experimental MCP Inspector connection client, when an agent runs it with no terminal attached.

1. **Check whether sign-in is needed at all.** `mcpdo` uses the same `oauth.json` and secret store as the other Inspector clients, so a server authorized through one of them connects without a prompt. Any OAuth flow runs during `connect`. `mcpdo` does not handle mid-session step-up; the one-shot CLI does.

2. **Connect.** Run `mcpdo connect my-server --format json`. When a browser sign-in is required, stdin and stderr are both non-TTY, and `MCP_AUTO_OPEN_ENABLED` is not forced on, the command exits `0` immediately and reports `pendingAuth: true` with an `authUrl`.

3. **Relay the URL and wait.** Give `authUrl` to the person who will sign in. Once they finish, `mcpdo connections/list` reports `pendingAuthSignedIn`, and the next real command against the connection completes it. Running `connect` again is the wrong fix for a pending sign-in.

4. **Use `--oauth-debug` knowingly.** It writes each OAuth step to stderr as a redacted `[oauth]` trace, but it moves the sign-in to the foreground before the daemon dials, so `connect` blocks even with no TTY. Refreshes that the daemon makes afterward are not traced.

5. **Read errors from stderr.** A failure produces one line of JSON with the exit codes and `code` names that `mcp-inspector --cli` uses.

6. **Know where tokens land.** Without an OS keychain, tokens go to the shared `secrets.json` file and never stay in memory, since the commands and the daemon are separate processes. The file is plaintext unless a key is supplied.